**I'd like sessions on our self-hosted Claude Managed Agents server to keep far less of each MCP tool's output. How low can I go, and what happens to the excess?**

Set `mcp.max_result_bytes` (environment variable `CMA_MCP__MAX_RESULT_BYTES`), the most bytes of a single MCP tool result that a session keeps. The lowest value is `1024`, and the default is `8388608`, which is 8 MiB. The server drops whatever goes past the limit.

```yaml
mcp:
  max_result_bytes: 65536
```

Raising the value has a practical ceiling. Even with a number above the default, the server refuses a response that is larger than 8 MiB.